`null` under a key in a Claude Platform user profile's `programs` field means Anthropic has no status to report for that program. If Anthropic hasn't enabled programs for the platform's organization, all of the keys hold `null`. The only other kind of value is an object with a `status`. That status reads `active` when the program applies to the user profile, and it reads `pending` or `rejected` when the program does not apply.